Employees, products, providers, paddocks, warehouses, cost centers and task types are the seven catalogs in the AGRI farm-management platform that Claude can be asked to maintain. A user with an AGRI account can hand that upkeep to Claude, which works directly inside the user's AGRI environment. The link between the two is agri-mcp.tcit.cl, a connector available in the Claude marketplace.